**All exchanges fail after the provider rotates keys**

If every token exchange for an issuer fails signature verification once the identity provider has rotated its signing keys, the keys registered with Claude Platform's Workload Identity Federation may be out of date. The remedy is to put the provider's new JWKS, its public key set, into the issuer configuration. This manual step is required on every rotation when `jwks.type` is `inline`, because nothing refreshes those keys automatically.